**Q: I signed up for Claude in my computer's browser and now I'd love to have it on my phone too. Do I need to make a second account for the mobile app?**

One account is enough, because a Claude account can be used across multiple devices. When you log in on the new device, enter the same email address that you use to log in on your usual device. In your case, open the Claude mobile app and enter the address you used when you signed up in the web browser, and you will reach the same account. If you use "Continue with email" and click the login link on the phone that requested it, you are redirected automatically to your logged-in account.